If you ever replaced the connect token or your own certificate authority (CA) of a Claude Enterprise MCP tunnel on Kubernetes, the Secret names may no longer match the usual ones. The connect token normally sits in `tunnel-connect`, the setup token in `tunnel-setup`, your CA in `tunnel-ca`, and your server certificate in `tunnel-tls`. The CA and server certificate stored by setup are in `mcp-tunnel`. Find the current names for deletion with `kubectl -n mcp-tunnel get secrets`.